**How to collect Medicaid policy PDFs from varied state sites**

These steps draw on the access notes in `STATES.md`, the scrape checklist of the fraud-detection skill in anthropics/healthcare.

1. **Confirm the host first.** The checklist found Alaska's manuals.medicaidalaska.com returning NXDOMAIN, with the content relocated to the DHSS extranet. For West Virginia, use bms.wv.gov, because the old dhhr.wv.gov/bms paths were dead. For Nevada, follow the 301 redirect from dhcfp.nv.gov to nevadamedicaid.nv.gov.

2. **Learn how the policy is divided.** Mississippi lists Administrative Code Title 23 as 39 per-Part PDFs on one flat index and also links a PDF of the entire code. New Mexico's NMAC 8.3xx Program Rules come to about 75 per-part PDFs. Wyoming's Acentra fiscal-agent portal has only three monolithic claim-type PDFs (CMS-1500, Institutional and Dental), so point to a service with a `#page=` chapter anchor and remember that the filenames are versioned quarterly.

3. **Avoid relying on HEAD requests in Nebraska.** Title 471 NAC, about 43 per-chapter PDFs, sits on the Secretary of State's React rules portal. There curl returns 200, but a HEAD request returns 405.

4. **Switch tools when a host blocks curl.** Vermont's roughly 25 DVHA supplement PDFs are divided between vtmedicaid.com, where curl works, and dvha.vermont.gov, where Incapsula answers 403 and a browser is required.

5. **Record what is absent.** The Vermont row notes no standalone Physician or Lab manual and places the home- and community-based services (HCBS) waivers under DAIL.